Thoroughness trumps speed when banks implement AI agents, because complex financial contexts, regulatory requirements and a direct effect on customer outcomes all apply at once. These conditions make the work harder than typical enterprise deployments. The assessment is Anthropic's, set out in its October 30, 2025 article "Building AI agents for financial services".